PulseAudio is required by the Zoom Video SDK for Linux for its raw audio functions. The `video-sdk/linux` skill of the Zoom plugin, a partner-built plugin in Anthropic's knowledge-work-plugins repository, labels PulseAudio setup the most common issue. Its fix installs the package and writes a two-line configuration file, `~/.config/zoomus.conf`, containing `[General]` and then `system.audio.type=default`:

```bash
sudo apt install -y pulseaudio
mkdir -p ~/.config
echo "[General]" > ~/.config/zoomus.conf
echo "system.audio.type=default" >> ~/.config/zoomus.conf
```